# Troubleshooting: The MCP Specification Changed, but My Version Check Noticed Nothing

**Symptom.** A maintainer tracks the Model Context Protocol (MCP) by watching its version string. The string has not moved, yet the specification contains updates that the maintainer had not seen.

**Cause.** The version string was never a record of every edit. MCP identifiers are strings in the format `YYYY-MM-DD`, and the date shows when backwards incompatible changes were last made. An update that maintains backwards compatibility does not increment the version. That behavior is deliberate: it allows incremental improvements and preserves interoperability between implementations.

**What an unchanged string tells you.** It tells you that no backwards incompatible change has been made since the date it shows. It does not tell you that the text is identical to what you read earlier.

**Related check: features due for removal.** The identifier also does not name the features that are marked Deprecated, meaning scheduled for removal. To find those, consult the deprecated features registry, which lists the features that are currently Deprecated. For any feature you rely on, there will be a documented migration path or a statement that none is required.

**How much time you have.** A Deprecated feature remains in the specification for at least twelve months before it is eligible for removal. The deprecation policy has an expedited-removal exception, under which the minimum drops to ninety days. Once eligible, the feature may be Removed in a future revision.

**Fix.** Keep watching the version string for incompatible changes, and add a regular look at the registry for the features you use.